A hillclimb is the method for applying Claude API cost levers once a project has an eval, that is, a check of the quality of its model outputs. The procedure makes one change at a time, tests that change against the eval, and then either keeps it or reverts it. In the `/claude-api cost-optimize` workflow this validation loop is Step 3.